**Q: Our plugins load in parallel and each one appends its tools as it finishes. Claude API cache hits are on and off at random. Related?**

That load order is a known cause. The `tools` list is the very start of the rendered prompt, and the cache key comes from the exact bytes of the prefix. The same tools in a different order produce a different prefix from the start, so nothing after it can be read from cache. With parallel loading, the order depends on which plugin finishes first.

Serialize the list deterministically by sorting on the tool name before every request. In Python:

```python
tools = sorted(loaded_tools, key=lambda t: t["name"])
```

As long as the set of tools stays the same, the order is then identical regardless of load timing.